Ravi works entirely from the keyboard. He wants to type one command in Claude Code, have a panel appear ready for keystrokes, dismiss it with Esc, and leave no extra line cluttering the conversation.

A Claude Code mod does this by opening a pane from a `command.run` hook. A pane is the mod's own region, a sidebar or a frame above the prompt depending on the terminal. The hook calls `$.ui.open`:

```javascript
on('command.run', { command: 'hello-tabs' }, async ($) => {
  await $.ui.open({ id: 'hello-tabs', title: 'Hello tabs', focus: true, closeOnEscape: true })
  return {}
})
```

Setting `focus: true` hands the keyboard to the pane, and `closeOnEscape: true` makes Esc close it. Because the hook returns `{}`, Claude Code prints nothing in the transcript. Ravi registers the `/hello-tabs` command itself in a `session.start` hook, and a `ui.render` hook supplies the pane's content.